**How do I get a list of which Claude Academy courses the people in my org are taking? Is there an API call for that?**

Yes. The Claude API has a beta endpoint named List Academy Enrollments, which belongs to its organization endpoints. You call it with the GET method at this path:

```
GET /v1/organizations/academy/enrollments
```

The call lists the Academy Enrollments of the organization's members. An Academy Enrollment shows one member's progress in one Claude Academy course, so the list covers both which courses members are in and their progress in each. The endpoint is documented in the beta part of the Claude API reference.